At a greeting-card kiosk, verses from `claude-fable-5` stream onto a touchscreen. A stream that was picking up an unfinished poem fails after three fresh lines. The kiosk retries, leaves those three lines in place, and appends whatever arrives next, so the finished card reads like two poems spliced together.

The kiosk uses Resumable Messages (beta, header `resumption-2026-10-08`), where a resuming request that fails with a stream `error` event is sent again with the same token. Each retry that the API serves generates new output. The three lines from the failed stream therefore don't belong with what the retry writes.

The fix is on the display side. The kiosk tracks which text the failed stream newly produced and removes that text from the touchscreen, leaving the retry's output to take its place.